**Coding help where the code already is**

Sam, a backend engineer, spends the day in a terminal and an editor. To get Claude's help with a bug, he copies functions into a browser tab, reads the reply, and pastes fixes back by hand. He would like Claude to work in the same environment he does.

Claude Code is the product for him. It is an agentic tool for coding with Claude in the terminal and in the IDE, the editor environment where developers write code. Sam uses it in those tools and no longer shuttles code to a browser chat. Plugins, which are shareable bundles of skills and connectors, are also made for Claude Code, so a team setup can reach it. If Sam wants structured practice, Claude Academy's free guided courses cover Claude Code.